# Finding the conversations that need you

Each conversation in the Claude Code VS Code extension is saved as a session, and the sessions list in the Activity Bar shows past and running ones for the open folder. Three tools keep a long list manageable: filters, groups, and tab dots.

**Filters** sit at the top of the list and require Claude Code v2.1.271 or later. **Filter by status** opens from the funnel icon and lets you check the states to display, for example **Needs input**, **Working**, or **Completed**. **Active** narrows the list to sessions that need your input, are working, or are unread, and it also keeps the session in whichever Claude tab you focused last. It appears as a toggle; where there is no toggle, check **Active** inside the **Filter by status** menu. The two combine additively: with **Active** on and **Completed** checked, you see the active sessions plus every completed one. No archived session appears while a filter is on.

**Groups** are arranged by hand. Right-clicking a session lets you put it in a new or existing group or take it out, with menu labels that depend on the **New Look** setting. Several sessions move at once if you `Cmd`-click them on Mac, or `Ctrl`-click on Windows/Linux, and then right-click the selection. A group's header has its own right-click menu for renaming or deleting the group. Deleting a group leaves its sessions in place as ungrouped entries.

**Tab dots** report on conversations open in tabs. A blue dot on the tab's icon tells you a permission request is pending, and an orange one tells you Claude completed its work while that tab was hidden.